A meal kit company is negotiating with several cloud vendors. Its support assistant calls the Claude API and saves money because a long, unchanging opening prompt is not processed afresh each time. The lead developer asks whether a move would mean losing that capability.

The capability is prompt caching, which resumes from a cached prompt prefix to cut cost and latency. It has stable status on the Claude API and on six other platforms:

* Amazon Bedrock
* Amazon Bedrock (bedrock-runtime)
* Claude Platform on AWS
* Claude Models on Google Cloud (Anthropic managed)
* Claude Models on Google Cloud (Google managed)
* Microsoft Foundry

Amazon, Google and Microsoft options are all on the list, including both Google Cloud variants. For any of these destinations, the developer can report that prompt caching is available as a stable feature.